Matching the service accounts in a Claude usage report against the ones an organization created can leave a `svac_...` ID unmatched. Such an ID may be missing from the organization's own list because Anthropic manages that account. In the legacy Usage and Cost API for Claude Console organizations, the Anthropic-managed service account is where usage from some Claude Managed Agents sessions is reported.